A help-desk product in C# shares one Claude client across its ticket-handling code. One screen, a quick reply suggester, needs its own time limit, and the developer's workaround has been to build a brand-new client each time that screen makes a request.

The Anthropic C# SDK offers `WithOptions` for this case. It can be called on any client or service, and it temporarily applies a modified configuration while reusing the same connection and thread pools. The original client or service is not affected, so the rest of the help desk keeps its existing settings.

```csharp
var message = await client
    .WithOptions(options =>
        options with { Timeout = TimeSpan.FromSeconds(42) }
    )
    .Messages.Create(parameters);
```

Here `client` is the shared `AnthropicClient` and `parameters` is the suggester's `MessageCreateParams`. Later calls made directly on `client` run with the configuration it had before.